**Doesn't the per-token price on the Claude API drop automatically when I reach a higher usage tier?**

It doesn't. All standard usage tiers (Start, Build and Scale) pay the listed model pricing. Volume discounts might be available if you're a high-volume user, but they are negotiated case by case. Academic and research discounts might be available too.

Enterprise customers with specific needs can arrange custom rate limits, volume discounts, dedicated support and custom terms. To open that conversation, email sales@anthropic.com or contact sales from the Claude Console at https://platform.claude.com/spending/rate-limits.